# Dreams and What Archiving Does to Them

In the Claude API, a *dream* is a job that runs asynchronously: it reads a memory store together with past sessions and then writes a reorganized version of that memory store. The API represents the job as a `BetaDream` object.

The destination of the reorganized content is controlled by `output_behavior`. Under the default, the dream produces a new memory store and leaves the input memory store as it was. Setting `output_behavior` to `update_existing` changes this, and the dream writes its result into the memory store that it read.

Once dreams have ended, a developer may want them out of everyday view. Archiving serves that purpose. A request to `POST /v1/dreams/{dream_id}/archive` hides a dream from the default list of dreams, and it applies to dreams in one of three statuses:

- `completed`
- `failed`
- `canceled`

Two properties define what the operation means. First, it is permanent: an archived dream cannot be unarchived. Second, it hides the dream and does not cut off access to it, because an archived dream can still be fetched by its ID. A team that archives last month's finished dreams gets a shorter default list, and anyone who kept a dream's ID can still retrieve that dream.

The Dreams API is in research preview. Its request and response shapes are volatile, and they may change without the deprecation period that stable endpoints receive. The endpoint and the fields named here fall under that condition.